Yuki writes software for a lab-results company and wants Claude's help with code on her own machine, sometimes from the command line and sometimes in the desktop app. She signs in with her Claude Enterprise account, and her company has accepted Anthropic's Business Associate Agreement (BAA).

Two surfaces fit: Claude Code in the terminal (via Claude Enterprise sign-in) and Claude Code in the Code tab of Claude Desktop. Each is eligible under the BAA by either of two routes. In the first, the Primary Owner applies the HIPAA configuration to Claude Code (local mode) and Cowork (local mode), a separate step from enabling HIPAA. In the second, zero data retention (ZDR) is enabled, which is for qualified accounts. With ZDR for Claude Code, Covered Models such as Claude Fable 5, which require 30-day data retention, can't be used in Claude Code unless Anthropic has expressly authorized it for the organization.